**Our account holds no other buckets. Does that match the recommendation?**

*It's empty now, but a different Anthropic organization in our company used it for customer-owned storage earlier.*

It meets only part of the recommendation. For an Amazon S3 bucket used in Enterprise Frontier Safeguards (EFS, beta) customer-owned storage, Anthropic recommends a dedicated cloud account with two properties: it holds only this bucket, and no other Anthropic organization has used it for customer-owned storage. Your account has the first property and lacks the second, so a fresh account is the closer fit. A dedicated account is a recommendation, and an account that holds other buckets can also be used. Whichever account you pick, don't plan to reuse a bucket, bucket name, key, or roles already tied to the other organization.